`ToolError` is the error class that a tool throws in the Anthropic TypeScript SDK to report a failure back to the model. A tool defined with the beta helper `betaZodTool` has a `run` function that executes the tool, and the error is thrown from inside that function. The class comes from `@anthropic-ai/sdk/resources/beta/messages`:

```typescript
import { ToolError } from "@anthropic-ai/sdk/resources/beta/messages";

// inside a tool's run function
throw new ToolError(`Invalid URL: ${input.url}`);
```